A job-search app stores the link to each posting in its own database and wants an agent to read the page and draft a cover letter. The agent's attempt to open the posting ends with the tool error `url_not_in_prior_context`.

In self-hosted Claude Managed Agents, the `web_fetch` tool fetches only URLs that come from certain sources, and this error means the address didn't come from one of them. The fix is in the app's client code: send the URL in a user message, for example in a line asking the agent to read that posting.

Some postings may still fail after the change. In that case, check whether the page redirects to another site, as a link does when it forwards to an employer's careers page. If it does, have the client send the final URL in the user message instead of the original link.